**True or false: check your understanding of the Managed Agents advisor**

In Claude Managed Agents (beta), the advisor is a model enabled in an agent's `multiagent` block for mid-turn guidance. Each consultation runs in its own thread. Judge each statement, then read the answer.

**1. A coordinator that calls `list_agents` sees the advisor next to its subagents.**
False. The advisor is not a roster agent and is invisible to that tool. Addressing it through `send_to_agent` does not work either.

**2. A research subagent can consult the advisor when it hits a dead end.**
False. Consultation belongs to the primary thread alone.

**3. A consultation usually opens with `session.thread_created` and `session.thread_status_running`.**
True. In the typical order, `agent.thread_message_received` follows with the advice, then `session.thread_status_idle` (`stop_reason: end_turn`), and finally `session.thread_status_terminated`.

**4. Once the advisor thread reports `session.thread_status_terminated`, the advice has arrived.**
False. The order above is typical, not guaranteed. The delivery can come after the advisor thread's idle or terminated events, so a client should wait for the delivery event itself. A failed consultation does not fail the agent's turn, which continues after a generic notice.

**5. An agent on `claude-opus-4-8` can use `claude-opus-4-8` as an advisor whose advice the client can read.**
True. It is a plaintext advisor, valid when the agent's own model is `claude-opus-4-8` or below.

**6. An agent on Claude Opus 5.6 can use that same plaintext advisor.**
False. The agent's model is above `claude-opus-4-8`, so the pairing is invalid and saving it returns a 400.